Arjun, a database platform engineer, exposes Google Cloud Spanner queries through a Model Context Protocol (MCP) server. His gateway should route each query by region without reading the request body.

In MCP revision 2026-07-28, he adds `x-mcp-header` to the `region` parameter in the `inputSchema` of his `execute_sql` tool, which tells Streamable HTTP clients to mirror that value into a header:

```json
"region": {
  "type": "string",
  "x-mcp-header": "Region"
}
```

A call with arguments `{"region": "us-west1", "query": "SELECT * FROM users"}` then carries these headers:

```http
Mcp-Method: tools/call
Mcp-Name: execute_sql
Mcp-Param-Region: us-west1
```

The annotation's value, `Region`, fills in the pattern `Mcp-Param-{name}`. The `region` value is copied rather than moved, so it also stays in the body's `arguments`. The `query` parameter has no annotation and gets no header.